Marcus builds a mobile app whose front end and back end sit in separate repositories. In one Claude Code session he has been changing both, and he wants to look over the edits to each before committing.

Claude Code 2.1.352 extended `/diff` in two ways that fit his setup. First, `/diff` gained tabs for the repositories in a session, including one brought in with `/add-dir`, so he can switch between the front end's changes and the back end's. Second, `/diff` now works in sessions started in a folder that holds several repositories. If Marcus launches `claude` from the parent folder that contains both projects, he can still type:

```
/diff
```

Either route, adding a second repository with `/add-dir` or starting from a shared parent folder, is covered by this release.